Kenji's platform team routes Claude Desktop on third-party (3P) through its own gateway for model inference. He is surprised to see devices still calling `api.anthropic.com` when a coding session starts, and he needs to explain the traffic to the firewall team.

The calls fall under non-essential telemetry. While `disableNonessentialTelemetry` is `false`, the perimeter firewall should allow two hosts. `claude.ai` receives analytics events. `api.anthropic.com` handles Claude Code usage telemetry and serves Anthropic's list of plugins, which Claude Code checks for plugin updates.

On the Gateway and Claude API providers only, `api.anthropic.com` also serves Anthropic's list of MCP servers, and Claude Code reads that list when it starts. Kenji's team uses the Gateway provider, so this startup request applies to them. A deployment on another provider, such as Amazon Bedrock or Microsoft Foundry, doesn't read that list.